A moving company's dispatch tool has to tell two kinds of Claude replies apart: ones meant for the customer and ones asking to schedule a crew. The developer is searching the reply text for phrases like "I'll schedule".

The Claude Messages API marks this case explicitly. When Claude determines that a tool call is needed, the response has `stop_reason: "tool_use"`, and its content includes a `tool_use` block. That block carries the tool's `name`, a unique `id` and the structured `input`. With the Python SDK, where `response` comes from `client.messages.create` with a `tools` array:

```python
if response.stop_reason == "tool_use":
    tool_use = next(block for block in response.content if block.type == "tool_use")
    print(tool_use.name, tool_use.id, tool_use.input)
```

The `name` tells dispatch which function to run and `input` supplies its arguments. The `id` must be kept, because the result sent back later refers to it as `tool_use_id`.